Print the reply, inspect the error, note the cancellation or resubmit: a handler for Claude batch output picks one action per request. Replies live in `result.result.message`, and only its `content` blocks of type `"text"` are printed. The choice follows `result.result.type` in the Message Batches API, whose values are `"succeeded"`, `"errored"`, `"canceled"` and `"expired"`. Below, `client` is the TypeScript SDK client and `messageBatch` is the created batch.

```typescript
const resubmit: string[] = [];
for await (const result of await client.messages.batches.results(
  messageBatch.id,
)) {
  if (result.result.type === "succeeded") {
    for (const block of result.result.message.content) {
      if (block.type === "text") console.log(block.text);
    }
  } else if (result.result.type === "expired") {
    resubmit.push(result.custom_id);
  } else {
    console.log(result.custom_id, result.result.type); // errored or canceled
  }
}
```